**Planning ahead: now and then our research assistant on Claude dumps dozens of blocks into the history in one go. How do I keep prompt caching from losing its place?**

Add a second `cache_control` breakpoint early. The lookback in Claude prompt caching checks at most 20 positions, so once the growing conversation pushes your breakpoint 20 or more blocks past the last cache write, the window misses that write.

Place the additional breakpoint closer to that position from the start. Timing matters because the lookback can only find entries that earlier requests already wrote, and writes happen only at breakpoints. With the second marker present from the beginning, a write accumulates at that spot before the large turn arrives. You have up to 4 breakpoints per request to work with.